One call under a second API key, with the client left as it is, is done by overriding a header on that request. Under Claude API version `2026-10-21` the SDKs send keys as bearer values, so TypeScript, Ruby and PHP code all target the authorization header:

```typescript
headers: { Authorization: `Bearer ${otherKey}` }
```

```ruby
extra_headers: {"authorization" => "Bearer #{other_key}"}
```

```php
'extraHeaders' => ['Authorization' => "Bearer {$otherKey}"]
```

Ruby code should not use `"x-api-key"` for this. In TypeScript and PHP, setting `X-Api-Key` sends both keys.